**Emeritus status for MCP Members and Maintainers**

Emeritus is the status for inactive role holders in the Model Context Protocol (MCP) project under SEP-2148 (MCP Contributor Ladder, Final, created 2026-01-15). Members with no contributions for 3 months may be moved to it, and they re-engage through a simplified re-familiarization process. Maintainers with no contributions for 6 months may be moved to it following review by Core Maintainers. For a Maintainer, merge rights are revoked at the transition, and re-engagement requires completing security and governance onboarding again.